# Lab exercise: record a Claude reply together with its request ID

In this exercise you write a Python script with the Anthropic Python SDK that sends one message to `claude-opus-5-6` and builds a record of three things: the `request-id` response header, the reply as a dictionary, and a note on the `stop_sequence` field.

**Step 1: prepare the editor.** In VS Code, set `python.analysis.typeCheckingMode` to `basic`, so that type errors appear and bugs surface earlier. The SDK describes nested request parameters as `TypedDict`s and responses as Pydantic models, which also gives you auto-complete and inline documentation.

**Step 2: write the script.**

```python
from anthropic import Anthropic

client = Anthropic()

response = client.messages.with_raw_response.create(
    max_tokens=1024,
    messages=[{"role": "user", "content": "Name three tide pool animals."}],
    model="claude-opus-5-6",
)
message = response.parse()

if message.stop_sequence is not None:
    note = "has a value"
elif "stop_sequence" not in message.model_fields_set:
    note = "absent"
else:
    note = "null"

record = {
    "request_id": response.headers.get("request-id"),
    "message": message.to_dict(),
    "stop_sequence": note,
}
print(record)
```

**Step 3: check your understanding.**

- *Why go through `.with_raw_response`?* This property, found on a resource such as `messages` and on the client, exposes the HTTP response and its headers. `parse()` then hands over the object that `messages.create()` would have returned.
- *Why `to_dict()`?* The record nests the message inside another dictionary. For a JSON string, `message.to_json()` is the helper to call.
- *Why two tests for `stop_sequence`?* A documented field reads as `None` whether the API sent `null` or left it out. Looking for the name in `model_fields_set` separates those cases: an absent name means that the field wasn't returned.